Five plans shared Opus as their default model once Claude Code 2.1.280 shipped. Max, Team Premium and Enterprise were on Opus already, and the release moved the other two, Pro and Team Standard, over from Sonnet to match them. The same version of Anthropic's coding tool also made Claude Opus 5.5 the default Opus model.